A veterinary clinic chain stores one database row per claude.ai project, and its developer plans to add an "upgraded" checkbox to that row. That schema assumes an upgrade changes a project in place, which it doesn't.

Upgrading a classic claude.ai project leaves two projects. The classic project is archived, and a second one, the upgraded project, is created in the new projects experience under its own ID. The database therefore needs two rows, or at least two ID columns.

The developer has to record the pairing herself, because no field links the two IDs. She can copy the new ID from the upgraded project's claude.ai URL. Either ID is accepted by the project tag endpoints, which are in beta under the header `ce-project-tags-2026-10-09`.